At a five-person startup, Kofi's team handles outages by replying under a message in their on-call channel, and he fears that adding Claude will force a ticketing system on them. The `oncall-setup` skill in Anthropic's oncall-kit does not require one. It has a capability slot called `incidents`, meaning the place where incident records live, and it treats threads in the on-call channel as the zero-infrastructure default. The alternatives are per-incident channels, if the team's incident tooling provisions them, pager incident objects, or tickets. The skill tells Claude to ask the human how an incident is declared today, bind to that answer, and never invent a new incident process during setup. Kofi describes his thread habit, and the `incidents` slot is bound to it.